Feature clients are the objects through which the Zoom Video SDK for Web reaches non-media features. Each one comes from a getter on the `VideoClient`: `getChatClient()` for chat, `getRecordingClient()` for recording, `getLiveTranscriptionClient()` for transcription and `getCommandClient()` for commands. The Zoom plugin's singleton hierarchy guide pairs each getter with the method to call on its client:

```javascript
client.getChatClient().send(message)
client.getRecordingClient().startCloudRecording()
client.getLiveTranscriptionClient().startLiveTranscription()
client.getCommandClient().send(text)
```